The vendor-agreement-review skill in the commercial-legal plugin (anthropics/claude-for-legal) gives special treatment to the deal-breaker, the one term that the team's playbook says to check first. If the contract contains it, Claude is told to flag it at the top of the memo and stop the detailed review. The skill explains: "There's no point spending 30 minutes on liability caps if the agreement gives the vendor rights to use customer data for training."